A sales operations lead likes the idea of Claude doing routine follow-up work while he travels, but he has three worries. He wants to see messages before they go out, he wants to hear something even when nothing has happened, and he does not want to lose sight of what was already handled.

Those worries line up with material in Anthropic and Andela's webinar "Scheduled tasks: hand Claude the work you repeat every week," which was set for Dec 22, 2026. Scheduled tasks are recurring jobs that Claude runs on a schedule while the user is away. The session teaches five habits for writing a task that runs well without its author present. Anthropic's listing names three of the five: asking for drafts, reporting on quiet days and keeping track of what's done. Each of these three matches one of the sales lead's concerns.